**Q: I'd like to try Bedrock on just one of the five runners in our Claude Code self-hosted environment and leave the others alone. Any catch?**

Yes. Claude Code cloud sessions are routed to an environment, not to a particular runner. A session that is requeued or resumed can also run on a different runner than the one it started on, so a session that began on your Bedrock runner could continue on one without those settings.

Configure every runner in the environment the same way, including its Amazon Bedrock settings. The same rule covers Google Cloud's Agent Platform (formerly Vertex AI). Self-hosted environments, which run sessions on your own infrastructure through runner processes you deploy, are in public beta on Team and Enterprise plans.